Three requirements separate Claude Enterprise from Claude Desktop's third-party deployment mode: keeping conversation history on the user's device, having data residency in multiple regions, and connecting to your own cloud provider for model inference. Claude Enterprise does not offer any of them. An organization that needs one or more of these finds them in Claude Desktop on third-party (3P).